# Design note: which credentials the application holds and which the agent uses

**Context.** We run two workloads on Claude Managed Agents (beta): a support agent that reads customer tickets and a coding agent with a mounted GitHub repository. We trust them to different degrees. Secrets for agents live in vaults.

**One workspace per workload.** The ability to start sessions in a workspace includes the ability to reference its vaults, so the two workloads' vaults go in separate workspaces. Each application authenticates through a Workload Identity Federation rule enabled only in its own workspace. That supplies short-lived Claude API access tokens and removes the long-lived key that could leak. Where federation is not an option, we use an API key scoped to the single workspace.

**Claude API credentials stay with the application.** No agent receives a Claude API key or access token, including through a vault. Sandbox code could call the Claude API with it directly, for example to start or delete sessions or to use web search and web fetch, and the agent's tool settings, approvals and budget would not cover those calls. A `limited` environment permits them only if `allowed_hosts` lets the sandbox reach `api.anthropic.com`, so we leave that host out.

**The application fetches third-party tokens.** When sandbox code uses a stored secret to obtain a token, the token comes back unredacted. Our application fetches such tokens itself and stores them in the vault.

**Keys are narrowed at the issuing service.** An agent's reach equals what its key allows. The coding agent's GitHub token is fine-grained with minimum permissions. Sandbox code can fetch and push with it throughout the session, so write access is granted only where the agent must push.